**Where does the policy-monitor skill in ai-governance-legal get its state from?**

It reads one config file. The policy-monitor skill in Anthropic's claude-for-legal repository loads its current state from this path:

```
~/.claude/plugins/config/claude-for-legal/ai-governance-legal/CLAUDE.md
```

Three sections of that file matter. `## AI policy commitments` holds the commitments extracted from the published policy. `## Use case registry` lists the approved, conditional and never use cases. `## Outputs` records the outputs folder path, the location of the AI policy document and the date of the last sweep. The commitments in this file are only a summary, so the skill also tells Claude to read the actual policy document before suggesting edits.